**Q: Claude Desktop on 3P, Windows. OK to copy the data folders while people still have the app open?**

No. Before you copy the user data folders of Claude Desktop on third-party (3P) for a backup, confirm that the app isn't running on the device. Open an elevated Windows PowerShell session and run:

```powershell
Get-Process -Name claude -ErrorAction SilentlyContinue
```

Start the copy only when this command lists nothing. Any output means a `claude` process is still running, so hold off. Signed-in users quit the app with **☰ > File > Exit**, and you can then run the command again. Once the list is empty, back up `C:\Users\<user>\AppData\Local\Claude-3p` and `C:\Users\<user>\AppData\Local\Packages\Claude_pzs8sxrjxfjjc\LocalCache` for each user, where those folders exist.